A mobile developer named Kofi wants to clear out leftover plugin dependencies for his team's app project. He ran `claude plugin prune`, the Claude Code shell command that removes auto-installed dependencies no installed plugin needs, but he never told it to work at the project level.

When no scope is given, `claude plugin prune` works at `user` scope. To aim it elsewhere, Kofi passes `-s` or its long form `--scope` with one of three values: `user`, `project`, or `local`. A scope names the settings file that the command writes to. For the team's project he runs:

```bash
claude plugin prune --scope project
```

The short form `claude plugin prune -s local` targets `local` scope in the same way.